A continuous improvement lead at a make-to-order plant is mapping how a customer's request becomes a priced quote. She needs to know where Claude's reading of the request sits in that flow and which number to track.

In the Claude for Manufacturing plugin, that flow is Chain 1, RFQ to quote, where RFQ means request for quote. The `customer-inquiry-intake` skill is step 1 of the chain. It feeds `data-consolidate` and then `quote-build`, and it emits the intake form in exactly the shape `quote-build` consumes. The skill's metric is quote turnaround.

Her map also needs two gates, both held by the estimator. The first is sending the drafted questions to the customer, and the second is confirming the bid/no-bid recommendation, which happens ahead of every costing step.